Setting up a new tunnel requires access to MCP tunnels, and archiving a leaked research preview tunnel in claude.ai is permanent. An organization that followed the "This is a beta tunnel" steps for a tunnel whose page showed no banner therefore has two things to raise: the leak notification and a request for that access. If the page did show the banner, the step is the notification alone. In both cases, after the archive, the message goes to your Anthropic account team.